`$client->messages->create()` sends a Messages request to the Claude API from the Anthropic PHP SDK and returns the resulting message. A basic call passes three named arguments: `maxTokens`, `messages` and `model`. The `Model` class that supplies the constant `CLAUDE_OPUS_5_6` is `Anthropic\Messages\Model`.

```php
use Anthropic\Messages\Model;

$client = new Client();

$message = $client->messages->create(
    maxTokens: 1024,
    messages: [['role' => 'user', 'content' => 'Hello, Claude']],
    model: Model::CLAUDE_OPUS_5_6,
);
```